**Claude Tag spend that appears in no channel row**

Some usage draws down Claude Tag's organization-wide limit while being absent from the per-channel breakdown. One-to-one Slack DMs from members who haven't connected a Claude account work this way during the limited time the organization pays for them. An admin who wants them ended can switch Claude Tag, which is Claude working in Slack, off for the workspace. Two settings on the Claude Tag page also do it: restricting Who can tag Claude to the organization, or disabling Allow direct messages.